**`TAU_BENCH_SETUP.md`: how Claude should handle the API key**

`TAU_BENCH_SETUP.md`, the τ-bench setup guide of Anthropic's "Picking the Right Model" workshop, tells Claude to begin by checking whether the key is reachable:

```bash
python3 -c "import os; print('set' if os.environ.get('ANTHROPIC_API_KEY') else 'missing')"
```

If the output is `set`, Claude is to write the key into `.env` with a small Python snippet that string-replaces the placeholder, so the value never reaches the transcript. If the output is `missing`, Claude is to have the user open `.env` and replace `<your_key_here>` themselves. The guide says not to hunt for the key in shell profiles or credential stores.